**Q: I'm building my first chat feature on the Claude API. Does Claude remember what my user said a minute ago, or is that my job?**

It's your app's job. The Claude API doesn't remember earlier messages, even though people chatting with Claude in your app expect it to know what they've already said. Your app has to send Claude the whole conversation with each new message.

In practice, you save every message in a list, including Claude's replies, and send the entire list whenever the user writes again. Leave the messages already in the list unchanged. Apps that don't want to resend the whole conversation every time can try message threads, a beta feature.